**Values at the top of `egress-check.sh`**

`egress-check.sh`, the egress check script for self-hosted Claude Code runners behind the self-hosted Agent Proxy (public beta), opens with nine values to set for your network:

```bash
PROXY_HOST='<proxy-host>'
PROXY_PORT=8443
API_IP='<api-ip>'
DNS_IP='<resolver-ip>'
UPSTREAM='<internal-upstream-ip> 443'
NODE='<node-or-host-ips> <port>'
KUBE_API='<kubernetes-api-ip> 443'
LOCAL_SSH='127.0.0.1 22'
DIRECT_API_OPEN=no
```

The template fills in `8443` for the proxy port, `127.0.0.1 22` for local SSH, and `no` for direct API access. Each value is validated by format, and one that does not fit makes the script print `Set <name>` and exit with status 2.